**Poll delivery (`events/poll`) in MCP Events**

Poll is the request/response delivery mode of the Model Context Protocol (MCP) Events extension, carried by the `events/poll` method. SEP-3415 (created 2026-10-05, Final) calls it the floor among the three modes. It works for stateless and serverless servers that have no outbound HTTP and no long-lived connections. It also works for clients behind NAT (network address translation) that have no public endpoint. The limitation is speed: latency is bounded by the polling interval.